**The council-minutes digest got pricier after an upgrade**

A local news site summarizes town council minutes with an agent that searches an archive. Since moving from Claude Opus 5.5 to Claude Opus 5.6, each digest pulls in more material, and the editor asks whether something is misconfigured.

It may simply be a model difference. On some tasks with search or document tools, Claude Opus 5.6 can read more than Claude Opus 5.5 does, at times more than the task requires. A short passage at the start of the system prompt can rein this in by asking for small tool outputs, narrow search terms, and a wider look only after a miss.

In Anthropic's testing, such a passage cut cost by 10–33 percent on document and research tasks, and slightly lowered web research and workflow evaluation scores. The site should compare digest quality before and after. The passage isn't recommended for coding.